Kenji sells coffee from a market stall and an online shop. He wants to know whether the past seven days brought in more than the seven before, and whether any payment looks odd.

The Revenue & Sales section of the Business Pulse report covers both questions. In the output template of the business-pulse skill in Anthropic's Small Business plugin, this section starts with 7-day settlements and their percentage change versus the prior 7 days. The next line gives PayPal and Square totals, which are omitted if not connected.

A list headed "Unusual transactions" follows. Each entry shows the amount, the counterparty and a status of failed, pending or large. When nothing qualifies, the template supplies a fixed sentence instead: "No unusual transactions this week." Kenji therefore sees either the payments to check or a statement that none were found.